**Q: I triple-checked that `grade` is a proper dict, yet `v1` still shows nothing in the claude-api skill's lite eval report. What else could it be?**

Look at `status`. A blank per-variant column in the report from `build-report-lite.mjs` has two possible causes. The first is a `grade` that isn't in `{metric_id: number}` form, which you've ruled out. The second is that every rep (each repeated run of a case) for that variant ended with a non-ok `status`. Check the `status` values your runner recorded for `v1`, fix whatever made the reps fail, and rebuild.

While the report is open, do the lite report's other check too: confirm that the variant count and the case count in the header match what you ran.